# Glossary for rolling out changes to a Claude Enterprise MCP tunnel

**Chart reference.** The address of the tunnel's Helm chart, `oci://us-docker.pkg.dev/anthropic-public-registry/charts/tunnel`, followed by a version and a digest: `tunnel:<chart-version>@<chart-digest>`. `helm upgrade` and `helm template` both take this pinned form, filled in with the values that you recorded or verified.

**Stopping tunnel client.** A tunnel client that is shutting down during a change. It refuses new requests and lets open calls run for up to 60 seconds, which supports the goal of interrupting as few calls as possible. The Helm upgrade options cover allowing more time, and they also cover a lost digest.

**Gap.** On a Docker Compose host, the period in a normal redeploy when no new request is accepted. It lasts until the open calls have ended and the new tunnel client has connected. A separate no-gap procedure keeps a single host serving.

**Ready.** On Kubernetes, the state of a pod that is connected to Anthropic.

**Complete change.** On Kubernetes, the point at which every new pod is Ready and no old pod remains.

**Stalled rollout.** A Kubernetes rollout whose new pods fail to become Ready. It needs correction right away, since the surviving old pods serve only until they restart.

**Research preview tunnel.** A tunnel in claude.ai whose page carries a **Beta** badge or **Beta token**, or has no **Connect tokens** section. Its owner reads the guidance on upgrading from research preview before deploying a change.

**New release.** A change that begins with the upgrade procedure, which verifies and prepares the release before the deploy steps run.